A city parks department is building a street-tree inventory tool, and its agent pauses whenever an arborist has to confirm a removal. The developer wants the smallest possible route that reacts to that pause. Claude Managed Agents webhooks fit: Anthropic POSTs a thin, signed notification (event type and resource IDs only) to an HTTPS endpoint registered in the Console.

After verifying the raw body with the Python SDK, the handler has three jobs. It branches on `data.type`, fetches the resource by the ID field named for it, and returns any 2xx status to acknowledge. For a session, that field is `data.session_id`; `data.id` is deprecated.

```python
event = client.beta.webhooks.unwrap(
    request.get_data(as_text=True),
    headers=dict(request.headers),
)
data = event.data
match data.type:                                                  # 1. branch
    case "session.status_idled":
        session = client.beta.sessions.retrieve(data.session_id)  # 2. fetch
        notify_arborist(session)
return "", 204                                                    # 3. acknowledge
```